**Our QA contractor has finished, and my boss also wants to delete the old app. Are these harmless housekeeping tasks?**

Both end connections, so check first. In Linked billing (beta) on Claude Platform, taking someone off your app's **Test users** list ends the connection that this test user approved. If your team still bills test requests through the contractor's link, that link goes away with them.

Deleting the app reaches much further: every customer connection ends at once.

Anthropic sends the customer no email in either case. The Admin and Billing members of the affected Claude organizations get no notice of a removed test user or a deleted app, so send your own message if they need to know.